The web search tool on the Claude API is priced at $10 USD per 1,000 searches. This fee does not replace token billing. Content generated by searching is also charged at standard token costs, so a request in which Claude searches the web has two cost components: the searches themselves and the tokens.